The Rivet Source Map is a reference file in the rivet-sdk skill of the Zoom plugin for Claude, a partner-built plugin in Anthropic's knowledge-work-plugins repository. Besides listing the Rivet documentation crawled for the skill, it names four repositories under the heading "External Validation Repos": `zoom/rivet-javascript-sample`, `zoom/isv-rivet-starter`, `zoom/Rivet-Server-Sample` and `zoom/rivet-javascript`.